**People move between teams constantly at my company. What does SCIM buy us in Claude Enterprise beyond creating accounts?**

Directory sync (SCIM) automates the group structure as well as provisioning. It pushes members and their group memberships from your directory, so when someone changes teams in the directory, Claude follows.

This matters because a control is only as accurate as the membership list underneath it. If a group's membership is stale, the controls that rely on that group reach the wrong people.

The benefit depends on your directory. When it is already accurate, sync keeps your Claude groups matched to it with no manual upkeep. With just-in-time (JIT) provisioning alone, groups don't sync, and admins maintain them by hand.